**Q: When I pull the conversation from a local session through the Claude Compliance API, the newest messages come first, don't they? I was planning to reverse them before display.**

No, the default order is the opposite. A local session's transcript is returned oldest-first by default, so it already runs in chronological order, and reversing it would put the latest messages at the top. The endpoint that reads the transcript takes the session's `local_session_id` in the path:

```
GET /v1/compliance/apps/sessions/local/{local_session_id}/messages
```

Each call reads the transcript of one local session, the one named by that ID.